`request completed` must show up as a new line on every cluster or host when a Claude Enterprise MCP tunnel runs on several of them. Read the proxy (`mcp-proxy`) log on each one, and have the organization member repeat the test tool call until none is left without a new line. The exception is a procedure that names the install to test, in which case this every-install rule doesn't apply.